**Claude runs in GitLab but cannot post comments or create a merge request**

When a Claude Code job executes but fails to leave comments or open merge requests, the token behind the job may not be allowed to do so. The Claude Code GitLab CI/CD integration, currently in beta, offers two ways to resolve this. One option is to switch to a Project Access Token that has the `api` scope. The other is to make sure that `CI_JOB_TOKEN` has sufficient permissions for the project.